**When does it make sense to tell Claude Fable 5.2 that a repo is its own, and when is that a bad idea?**

The deciding question is whether you want the design to improve as the work goes along. If you do, add this sentence to the prompt:

```text
You are the owner and long-term maintainer of this codebase, and its design is up to you.
```

If the code belongs to the user and they want it touched as little as possible, omit the sentence. When it goes into a system prompt, add it in new conversations only. On Claude Fable 5.2, resuming a stored conversation after editing `system` can fail the prefix check, and a request that fails it gets a 400 error.